No warning appears in the app for people using Claude Desktop on third-party clouds when their idle sessions are set to be deleted after December 17, 2026. Anthropic addressed its November 3, 2026 changelog notice to admins, who have until 12 pm PT on that December date to keep the sessions. The deletion comes from the end of an admin setting, `sessionRetentionHold`, called Suspend session deletion.